**Q: I assumed the standup command in the Slack plugin pulls a whole week of my messages. Is that right?**

No, the window is shorter. The `standup` command in the partner-built Slack plugin (repository anthropics/knowledge-work-plugins) tells Claude to search with the tool `slack_search_public`, using two filters. The first is `from:<@USER_ID>`, which restricts results to messages you sent; the ID comes from an earlier call to `slack_read_user_profile`. The second is `after:`, set to yesterday's date. According to the command, this search is meant to capture messages from the last working day, and those messages are what Claude then sorts into the themes of your standup.